**Q: It looks like the C# Zoom Video SDK samples convert YUV video themselves even though the C++/CLI wrapper does it already. Am I right that the C# copy can go?**

You are. The production quality review in the Zoom plugin's "UI Integration Guide for Zoom Video SDK Windows", in Anthropic's knowledge-work-plugins repository, spots duplicate YUV conversion code in both C# samples and recommends removing it, because the C++/CLI wrapper (ZoomVideoSDK.Wrapper) already handles YUV conversion. The ratings differ slightly: info severity for ZoomVideoSDK.WinForms and low severity for ZoomVideoSDK.WPF.